**Questions and answers about Launch Radar**

*What does Launch Radar do?*
It is a Claude Managed Agent template, slug `launch-radar`, published in Anthropic's GitHub repository anthropics/claude-for-legal. On a schedule it scans a product team's Jira, Linear or Asana launch tracker to find launches that will probably need legal review within the next few weeks.

*What standard are launches measured against?*
Each one is triaged against the risk calibration of the product counsel, the lawyer who reviews the launches.

*What does it deliver?*
The result is a weekly radar memo with three kinds of content: what's coming, what needs legal attention and what triggered a flag.

*Why are tickets considered untrusted?*
The README gives two reasons. A product manager can enter arbitrary text in a ticket's title, description or comments, and an attacker can file a ticket.

*Does a triage result confirm that a ticket is accurate?*
No. The triage routes on the content of a ticket without vouching for it.

*How does the design respond to that risk?*
It isolates the work in three tiers: `tracker-reader` first, then `risk-classifier` with the orchestrator, then `memo-writer`. Only the first tier touches untrusted tracker content.

*Will the radar write a full legal review memo?*
It does not draft one inline. The orchestrator emits a `handoff_request`, and `scripts/orchestrate.py` routes it to the `launch-review` skill in a fresh session.